**Handling failures from Create Skill**

*My Skill upload to the Claude API returned a 400 and I can't tell why from the status alone. Where's the detail, and what codes should I expect?*

Read `error.details.error_code` in the response body. The beta Create Skill endpoint (`POST /v1/skills`) has five specific codes that arrive with HTTP status 400:

- `claude_code_key_creator_not_member`
- `cmek_key_disabled`
- `cmek_key_network_blocked`
- `organization_on_hold`
- `storage_quota_exceeded`

A sixth, `cmek_context_unavailable`, arrives with HTTP status 503 instead. Those six are not the only possible failures, because this endpoint, like any Claude API method, can also return the general HTTP errors. Include a fallback in your handler for responses that match none of them.